**Verify on the raw body, not after JSON parsing**

A webhook handler should check the signature on the raw request body. Implementing that check after the body has been parsed as JSON is a common failure point in transcription pipelines built on Zoom AI Services Scribe, where batch jobs can be monitored by webhook notifications. That warning comes from the Zoom plugin for Claude in anthropics/knowledge-work-plugins, in its Scribe Transcription Pipeline use case.